A climbing gym's route-setting agent keeps notes on every wall and erases files for retired routes. The owner wants those old files preserved, but the developer hesitates to touch the deletion setting, fearing that new notes would stop being saved too.

They would keep saving. The agent runs on Claude Managed Agents (beta) in a self-hosted sandbox, where the SDK's `EnvironmentWorker` syncs attached memory stores, which are files held by Anthropic and copied into the sandbox. Its `memory_sync_deletions` option (Python; `memorySyncDeletions` in TypeScript, `MemorySyncDeletions` in Go) governs one thing: whether a file removed in the sandbox is also deleted from the store. Uploads and downloads behave identically under `"enabled"`, `"log_only"` and `"disabled"`.

```python
EnvironmentWorker(
    client,
    environment_id=environment_id,
    environment_key=environment_key,
    workdir="/workspace",
    memory_sync_deletions="disabled",
)
```

With this worker, new and edited route notes still upload, and retired ones remain in the store.